The component named desktop-steward is included in the Desktop Steward plugin, which is listed in the Claude marketplace. Its description begins, "Work with files and paperwork on the user's computer through Desktop Steward." The description then says when to use it: when the user asks for tasks such as tidying or sorting a folder, finding duplicate photos, freeing disk space, or finding documents by topic.